Cosmos by Harness, a software factory platform whose agents are powered by Claude, keeps people in control through what its Claude Marketplace listing calls "Human in the loop". The customer makes three decisions. One is what the agents may change, another is which checks must pass, and the third is where a person gives approval.